The Plugins API error `plugin_name_taken` (status `409`, from `POST /v1/organizations/plugins`, Claude Enterprise only) says the target marketplace already has that name in use. If an earlier attempt of yours might have created the plugin, begin by finding out whether that upload was stored. The error may include `details.plugin_id`, but someone else might have made that plugin. Upload a version to it only when it is the plugin you meant to update. In every other case, including when `details.plugin_id` is absent, change the manifest `name` and upload under the new name.